# What an MCP Server Card describes

The Model Context Protocol (MCP) gained a format for describing servers before a connection exists with SEP-2127, "MCP Server Cards - HTTP Server Discovery". The proposal was created on 2026-01-21 on the Extensions Track and has Final status. It stands as a record of the accepted design, and later protocol changes are not reflected in it.

An MCP Server Card is a static metadata document about one remote MCP server. Its purpose is to let a client find a server and connect to it without having known beforehand that the server existed. A card has three kinds of content:

- **Identity:** `name`, `version` and `description`, plus the optional `title`, `icons`, `repository` and `websiteUrl`.
- **Remote transport endpoints:** URLs, headers, variable templates and supported protocol versions.
- **Optional namespaced `_meta` data.**

Among the connection details, `supportedProtocolVersions` answers a narrow question for the client: can it attempt a connection to this server?

The word "remote" sets the boundary of the format. Packages that a user installs locally, together with their runtime configuration, belong to `server.json`, the format for MCP Registry entries. The Registry owns that schema. The Server Card extension defines neither a `Server` superset nor package-installation types.

The two formats still meet on identity, documentation and remote endpoints. On those concepts they use compatible metadata and field names where that is practical. Tools that read both have less to translate, and each owner remains free to change its own schema independently.

Publishing a card is a choice. The extension is optional and additive, so an MCP server without a card keeps working normally through standard MCP connections and runtime discovery.